# Glossary: retention and encryption terms for CMEK on Claude Platform

**Customer-managed encryption key (CMEK).** A key, managed by the customer, that encrypts stored data. On Claude Platform it is attached to a workspace, and the workspace must use either Standard data retention or Enterprise Frontier Safeguards.

**Standard data retention.** The workspace setting under which data is retained for 30 days. It is one of the two configurations that accept a customer-managed key.

**Legacy zero data retention (Legacy ZDR).** An arrangement in which Anthropic doesn't store your prompts or responses on Claude Platform. Since CMEK works on stored data, Legacy ZDR and CMEK can't be used in the same workspace.

**Enterprise Frontier Safeguards (EFS).** A beta feature that is itself zero data retention (ZDR). An EFS workspace differs from a Legacy ZDR workspace in that it can have a key attached.

**Sealed Safety Data.** The data of an EFS workspace that is written to storage the customer owns.

**Safety screening metadata.** Records derived from Anthropic's automated safety scans, such as pattern identifiers and match indicators. They are not conversation content. Anthropic retains them under Anthropic-managed encryption, so they remain readable after the customer revokes the key.

**Preservation.** Anthropic's keeping of specific records under Anthropic-managed encryption, outside the customer's key. It is limited to three narrow cases: a legal requirement to retain records, exigent risk of serious harm, and violations of Section D.4 of Anthropic's Commercial Terms of Service or equivalent terms in the customer's other applicable agreement with Anthropic.

**Reason code.** The part of a Compliance API Activity Feed event that conveys the purpose of a preservation. Every instance of preservation generates a corresponding event with such a code.